"Which of our Workspaces have these two user profiles attached?" An operations analyst at a publishing house gets this question from her manager and wants Terraform to answer it.

In the Anthropic Terraform provider (public beta), the `anthropic_beta_workspaces` data source has a filter called `user_profile_ids`. It returns only the Workspaces that have one of the given user profiles attached. User profile IDs have the form `uprof_...`, and the list can hold at most 10 of them.

```hcl
data "anthropic_beta_workspaces" "by_profile" {
  user_profile_ids = var.profile_ids
}
```

Two conditions matter to her. If the list is empty, it matches nothing, so she gets no Workspaces back. The filter also restricts paging: `before_id` isn't accepted together with it, and paging goes forward with `after_id`. The matching Workspaces arrive in the read-only `items` list.